Two groups of cells sit apart on an immunologist's map of a sample, and she wants to know which genes set one apart from the other.

Her cells were profiled with CITE-seq, which measures RNA and surface proteins together, and grouped by Leiden clustering into labels stored in `adata.obs["leiden"]`. The totalVI reference in the scvi-tools skill of Anthropic's Bio-Research plugin compares two clusters with the trained model's `differential_expression` method:

```python
de_rna = model.differential_expression(
    groupby="leiden",
    group1="0",
    group2="1"
)
```

`groupby="leiden"` names the cluster labels to use, and `group1="0"` and `group2="1"` pick the two clusters, written as strings. This call, with no `mode` argument, is the reference's RNA differential expression. The resulting table, `de_rna`, is what it filters afterward for significant genes.